**We run short engagement surveys in Windmill. I assume I can send one from Claude right away, not just schedule it for later. Correct?**

Yes. The Windmill HR connector for Claude handles pulse surveys, which Windmill calls pulses, and it can either schedule them or send them instantly. It can also create a pulse, nudge people who haven't responded, and analyze the results. The listing offers this example request: "Send the engagement pulse to the engineering team now". After that, you could ask Claude to nudge the non-responders and then to analyze what came back.